**I inherited an MCP tunnel in Claude Enterprise from a colleague who left, and there seems to be a leftover certificate authority that nothing uses. I was told setup is a one-time thing. Am I stuck with it?**

No. For MCP tunnels in Claude Enterprise, setup repairs include revoking an unused CA (certificate authority) and running setup again, so setup isn't limited to a single run.

Check your network before a rerun. The `setup` component connects to `api.anthropic.com` on TCP 443 for each run with a setup token, including a later CA replacement. If your organization has a Claude IP allowlist, it applies to setup tokens, and Anthropic checks the address when setup runs. A missing egress address makes setup fail with 403, and an Owner or Primary Owner is the one who adds it.